A greenhouse controller lets growers adjust conditions by chatting with Claude through the Claude API. Its temperature function expects a number, but some calls arrive with the text "twenty-two" or "22C", and the developer has been patching the handler with conversion code for each new variant.

Tool calls with the wrong parameter types most likely come from an ambiguous schema, meaning the definition of the tool's inputs leaves the type open to interpretation. Claude API tool use offers two fixes. One is to turn on strict mode by adding `strict: true` to the tool definition, which applies only if the schema is within the subset that strict mode supports. The other is to add `input_examples` to the tool, with sample inputs such as a temperature given as the number 22. If the greenhouse schema falls outside the supported subset, `input_examples` is the remaining option.